A wholesale bakery's order-summary tool should run on the bakery's bill, and its developer tests from Python, the command line, and raw HTTP. Where does the bakery's credential go?

With Linked billing on Claude Platform (Claude Platform OAuth is in beta), the customer's OAuth access token replaces your operator service account's credential. The Python Anthropic SDK takes it as the client's authentication token:

```python
client = anthropic.Anthropic(auth_token=customer_access_token)

message = client.messages.create(
    model="claude-opus-5-6",
    max_tokens=1024,
    messages=[{"role": "user", "content": "Summarize today's orders"}],
)
```

For an `ant` CLI command, set `ANTHROPIC_AUTH_TOKEN` to the token. Over HTTP, send it as a bearer token in the `Authorization` header and omit `x-api-key`. Wherever the token is used, unset `ANTHROPIC_API_KEY`, because some clients send that key instead and Anthropic can then bill you.